**I keep seeing Entendre mentioned alongside Claude. What is it, and is it something Anthropic actually lists?**

Yes, Entendre has a listing in Anthropic's Claude marketplace, at claude.com/marketplace/plugins/entendre. Its tagline there reads "Manage accounting and reporting with agents", which tells you its field: accounting work done through Claude. The listing explains that it connects Claude to Entendre's Unified API, and that this connection lets you work across your accounting data from a single conversation with Claude. To set it up, the page offers an "Add to Claude" link, which opens in a new tab.